The "Connect" button appeared on the left side of version 1 of the MCP Inspector, the browser-based testing tool in the Python MCP SDK. Clicking it started the MCP (Model Context Protocol) server and loaded the server's tools. Claude Academy's tutorial pictures and video show this older version. Version 2, which `mcp dev` now starts, uses a switch on the server's card instead.